A grocery delivery startup has two bulk jobs written in Go. One sorts thousands of short customer comments into categories with Claude. The other, still being designed, writes very long supplier reports and depends on a capability that is still in beta. The developer wonders whether both can share the same client calls.

They cannot, because the Claude Go SDK exposes the Message Batches API through two services. `client.Messages.Batches` handles standard batches, so the comment sorter stays there. `client.Beta.Messages.Batches` is for any batch that needs a beta feature, and it works with `Beta`-prefixed types such as `BetaMessageBatchNewParams`.

The report job belongs on the second service if it uses, for example, the `output-300k-2026-03-24` beta. That beta raises the `max_tokens` cap to 300,000 for batches on supported models, which do not include Claude Opus 5.6 or Claude Sonnet 5.6.